Oluwaseun, a junior developer, has just launched the renewal exercise in Anthropic's `anthropics/agent-sdk-workshop` repository with `./workshop breakout account-intelligence`. He has never worked in sales and does not know what to ask.

The Account Intelligence breakout, which builds an agent that briefs account executives before renewal calls, supplies test prompts about its mock accounts. The default is "Brief me on Pelledryn Data Sciences (A-2201) before Friday's renewal call". Three more cover different angles:

- "Review all four accounts with upcoming renewals. Which needs attention first?"
- "Is Azurite Clinical Networks (A-3340) salvageable or should we expect churn?"
- "What's the upsell play for Glasswick Content Works (A-1908)?"

These ask the agent to prioritize across accounts, judge an at-risk customer with declining usage, and find expansion room in a rock-solid, multi-year customer.